While adding video consultations to an interior design firm's Flutter app, Kwame searches the plugin's reference material for one particular class name and finds nothing. He wants to know whether the name does not exist or the material simply has a gap.

A gap is possible. The Video SDK Flutter troubleshooting notes of the Zoom plugin, a partner-built Claude plugin in Anthropic's knowledge-work-plugins repository, explain where the skill's Flutter reference came from. It was discovered from docs links and crawled, meaning its pages were fetched automatically, from `sdk/custom/flutter/index.html`. That crawl completed with one page-level error among a very large set of pages.

The notes suggest a targeted recrawl of missing pages if a specific symbol cannot be found. Kwame therefore fetches again only the reference pages that appear to be missing, and checks them for his symbol before deciding that it is absent from the SDK.